**Is there a quick checklist for judging whether an organization has local MCP servers under control?**

The Model Context Protocol (MCP) local server security checklist for a fleet, meaning all of an organization's managed machines, has five items:

1. An allowlist of approved servers is maintained, with published acceptance criteria.
2. MCP client configurations on managed machines are inventoried continuously.
3. A default isolation posture for local servers is documented.
4. Audit logs of MCP activity on managed machines are kept.
5. The organization can block a specific server's egress (outbound network traffic) and rotate its credentials across the fleet.

The list concerns servers running on users' laptops and workstations, typically launched over stdio. Remote or hosted MCP servers call for different controls.